A researcher who wants to reanalyze a published dataset, validate a finding, or compare results against a public cohort needs the raw sequencing data first. Anthropic's bio-research plugin names exactly these three cases as the time to use the GEO/SRA data acquisition workflow of its nextflow-development skill, which downloads data from NCBI GEO/SRA and readies it for nf-core pipelines.